A band of about ±28% results when a 3.6-day weighted average standard deviation in payment lag is divided by a 12.7-day weighted average mean lag. Those two numbers are sample data for three customers, and the ratio expresses how much their payment timing has varied historically. The ratio is called `band_pct`, and it is how the worked example of cash-flow-snapshot, a skill in Anthropic's Small Business plugin, sets the confidence band for its forecast.